**Q: Is it true you're supposed to put the literal words users say into a Claude skill's description?**

Yes. Anthropic's guide to building skills for Claude holds up a description for Linear project workflows as a good example, because it includes trigger phrases, meaning words in a request that signal the skill should be used:

```
description: Manages Linear project workflows including sprint planning, task creation, and status tracking. Use when user mentions "sprint", "Linear tasks", "project planning", or asks to "create tickets".
```

The first sentence covers the work: planning sprints, creating tasks and tracking status. The second sentence is the trigger clause, which quotes three terms a user might mention and one request they might make, "create tickets".